Before you give an existing Claude SDK client automatic retries for refusals, look at whether its messages resume. Two setups matter: `resumption` switched on, and the automatic resume that the SDK helpers provide. Both belong to Resumable Messages, and neither works together with the middleware that performs those retries. That middleware is client-side fallback, which is in beta and available only on the Messages API. Avoiding just one of the two setups isn't enough if the other is in use.